Seedance 2.0, one of the video models available through QuickDesign, accepts every integer duration from 4 through 15 seconds, according to the QuickDesign skill: `4, 5, 6, 7, 8, 9, 10, 11, 12, 13, 14, 15`. The value `"auto"` is also allowed and lets the model pick the length. The skill stresses that the lower bound is 4 seconds, not 1, and that rounding to "standard" values of 5, 10 or 15 is unnecessary. Legacy Seedance 1.x takes only 5 or 10 seconds, and the skill's instruction is to always use 2.0.